**I have a URL policy and an approval callback. Am I ready to enable `javascript_exec`?**

*Experienced with browser automation, new to Claude's SDK browser toolset. Anything else to set up before allowing scripts?*

Yes: egress rules. Leave `javascript_exec` off until rules enforced on the network restrict the browser's outbound connections to just the hosts the task requires. The reason is that a script is able to send the page's content to any address within the browser's reach.

The URL policy doesn't fill that role, since it examines only the URL in a `navigate` call. The `confirm` callable is required for enabling the member, but the egress limit is a separate precondition. This holds for the browser toolset, currently in beta, in both the Python and TypeScript SDKs.